A marina's operations assistant can run shell commands on the harbor office's server. A contractor suggests plugging in a tide-and-weather tool server of unknown authorship, arguing that it only returns forecasts.

In Claude Managed Agents (beta), a self-hosted sandbox worker can act as client to an MCP (Model Context Protocol) server and serve its tools as custom tools, meaning tools that your own code runs. The forecast argument misses the risk. Each wrapped tool's name, description, and results enter the model's context like those of any other tool. They are untrusted input, and they can influence what the agent does with its other tools, including `bash` on the worker host.

The rule is to wrap only MCP servers that you operate or trust. The marina should leave this one unwrapped unless it comes to trust it, or run a tide server of its own.